Owen's desktop chat client keeps one connection open to a Claude agent. After a user sends `/clear`, the agent starts over, but the window still shows the old transcript. His workaround is to scan the user's typed text for that command.

The Python Agent SDK offers a direct signal. It emits a `ConversationResetMessage` when the conversation is replaced without ending the connection, and `/clear` is one such case. Owen can drop the text scanning and empty his transcript view when a `ConversationResetMessage` appears in the message stream.

The message requires Python Agent SDK 0.2.137 or later, so he first confirms which version of the `claude-agent-sdk` package he has installed. It carries three string fields: `new_conversation_id`, `uuid`, and `session_id`.